# How to supply plugins to Claude Code in a CI container

This procedure prepares a Linux container that runs Claude Code non-interactively with the `-p` flag.

1. **Bundle the plugins.** Put a pre-populated plugins directory in the image and point `CLAUDE_CODE_PLUGIN_SEED_DIR` at it. Seed directories are read-only. At startup Claude Code registers the marketplaces it finds there and uses the pre-cached plugins with no re-cloning. List several seeds with `:` between them (`;` on Windows).
2. **Load plugins for the session.** `CLAUDE_CODE_PLUGIN_DIRS` names directories that load just as they would through the `--plugin-dir` flag. It uses the same separators and needs v2.1.280 or later. Every entry has to be absolute or begin with `~`, since relative paths are skipped.
3. **Avoid SSH.** If the container has no SSH key configured for `github.com`, set `CLAUDE_CODE_PLUGIN_PREFER_HTTPS=1`. GitHub `owner/repo` shorthand sources then clone over HTTPS during plugin install and update and during `/plugin marketplace add` and `update`.
4. **Surface telemetry failures.** If the job exports OpenTelemetry data, set `CLAUDE_CODE_OTEL_DIAG_STDERR=1` (v2.1.179 or later). Exporter diagnostic errors such as a Prometheus port collision then reach stderr in `-p` and Agent SDK sessions. Without it they appear only under `--debug`.

```bash
export CLAUDE_CODE_PLUGIN_SEED_DIR="/opt/seed/base:/opt/seed/team"
export CLAUDE_CODE_PLUGIN_DIRS="/workspace/plugins/lint"
export CLAUDE_CODE_PLUGIN_PREFER_HTTPS="1"
export CLAUDE_CODE_OTEL_DIAG_STDERR="1"
claude -p "Summarize the failing tests"
```

An entry such as `./plugins/lint` in step 2 would not load.